**How to prepare a change under the `backend-conventions` skill**

The sample `backend-conventions` skill in the GitHub repository anthropics/terraform-provider-anthropic gives an agent a few rules for work in a backend monorepo. The body of its `SKILL.md` file reads:

```markdown
- TypeScript: strict mode, no default exports, zod at every trust boundary.
- Tests live next to the code as *.test.ts and run with `pnpm test`.
- Commits follow Conventional Commits; one logical change per PR.
See CHECKLIST.md before opening a pull request.
```

Taken in the order that a change moves from editor to pull request (PR), the rules give these steps.

1. Write the code. TypeScript is in strict mode, default exports are not used, and zod is applied at every trust boundary.
2. Place the tests. A test file sits beside the code and has a name that matches `*.test.ts`.
3. Run the tests with this command:

```sh
pnpm test
```

4. Commit the work. The skill names Conventional Commits as the convention that commits follow.
5. Check the scope. A pull request carries one logical change, so two separate logical changes go into two pull requests.
6. Read `CHECKLIST.md`. The skill sends the agent to that file before a pull request is opened.

The first three steps cover the code and its tests, and the last three cover how the work is committed and submitted.